Phase 2b of the Canopy build plan, in Anthropic's archived repository anthropics/riv2025-long-horizon-coding-agent-demo, builds the backend of the Canopy project management app. It begins with a Lambda handler router, `index.ts`, that dispatches to handler modules, and DynamoDB client helpers in `db.ts`. Project handlers import `CreateProjectSchema` from `@canopy/shared` and validate with `.parse()`. Issue handlers provide CRUD plus bulk update, and sprint handlers create, start and complete sprints with a state machine. Handlers for boards, comments and search finish the set.